An undocumented field sometimes belongs inside a nested part of a Claude API request, such as the metadata of a message request. In the Anthropic Java SDK, the field is added on the builder for that inner class, whether it represents headers, query parameters or body content. Writing is done with `putAdditionalProperty()`, and the built inner object exposes the result through `_additionalProperties()`.

```java
Metadata metadata = Metadata.builder()
    .putAdditionalProperty("secretProperty", JsonValue.from("42"))
    .build();
```

The `metadata` object is then passed to `.metadata(...)` on the `MessageCreateParams` builder.